To react to a Claude-specific failure separately from other failures, a Swift app orders its `catch` clauses from specific to general around `session.respond(to:)`. The named clause handles a case such as a missing credential, and the final unnamed clause receives errors from Apple's Foundation Models framework and transport errors. This is the `ClaudeError` matching pattern of the Claude for Foundation Models package, whose APIs are in beta and may change.

```swift
let session = LanguageModelSession(model: model) // a ClaudeLanguageModel
do {
  let response = try await session.respond(to: prompt)
  print(response.content)
} catch ClaudeError.missingCredential {
  /* prompt for an API key */
} catch {
  /* Foundation Models and transport errors */
}
```